The lead of an internal tools team hears the same complaint from colleagues: they name a document in their question, and the assistant still pauses to fetch it in a separate step before saying anything useful.

Model Context Protocol (MCP) resources address this. A resource is information that an MCP server exposes so that the client can include it directly in the prompt. When the client reads the named document as a resource and adds it to the prompt, the content becomes part of the initial context, which allows immediate responses about the data. For the user, this is smoother than having the AI model make separate tool calls to access document contents. The team's client sends a ReadResourceRequest and takes the content from the ReadResourceResult that the server returns.